**File verdict timeout (ms)** gives the beta file checks of Inference hooks (Claude Enterprise) a time budget separate from the one for prompts: 1 to 10,000ms, with 10,000ms as the default. Sending the file frame, the verdict request for a file, is part of that budget, and a slower verdict counts as an unreachable AI security server. You can edit this field and **Largest file size (MB)** even while **Check files** is off. Click **Save changes** or press Enter to store an edit, or **Discard** to drop it.